**Which Rockhopper MCP tools cover versions and change history?**

Rockhopper MCP, the Claude marketplace integration that connects governed spreadsheets, presentations and documents to an AI assistant, includes five tools in this area:

- `create_version`
- `get_file_versions`
- `get_cell_history`
- `get_unattributed_changes`
- `discard_changes`

They sit alongside the listing's description of change review, in which the assistant shows exactly what changed between versions, down to the cell, and whether a person or an AI agent made each edit. One limit applies across the product: Rockhopper does not edit cell data or formulas directly. The integration works on files enrolled in your Rockhopper workspace.